**How to Approach Onboarding a Business with the Check Server for Claude**

Check, a payroll infrastructure platform for the US, is listed in the Claude marketplace on claude.com so that users can run payroll, manage workers and file taxes via Check from Claude. This outline pairs setup jobs with the tool names that the listing shows. The pairing follows the names, and the order is illustrative.

1. **Start in the sandbox.** The Check server has a separate sandbox endpoint for safe testing.
2. **Set the scope.** The server supports a read-only mode and per-toolset filtering, which together provide scoped access. Onboarding creates records, so filtering by toolset is the control that fits this job.
3. **Add the business.** The listed tools include `create_company`, `create_company_group`, `create_bank_account` and `create_company_provided_document`.
4. **Add workers.** Onboarding covers workers as well as businesses, and `create_contractor` appears among the listed tools.
5. **Configure benefits and deductions.** The benefit tools shown are `create_benefit` and `create_company_benefit`.
6. **Handle communications and components.** The listing names `create_communication` and `create_component`, and it gives the creation of embeddable component links as one use of the server.

Once a business is set up, the listing's remaining uses apply: running and approving payrolls, and generating audit and census reports.